`run_timestamp` and `data_as_of` are the two required timestamps on the pulse day record in the claude-for-manufacturing plugin, and both carry a time zone. `run_timestamp` is when the record was computed. `data_as_of` is the newest source refresh that the record's figures rest on, and it is null only when no source could be read.

```yaml
run_timestamp: 2026-08-31T04:12:00-04:00
data_as_of: 2026-08-31T03:55:00-04:00
```